For Claude to call a Google API host like `storage.googleapis.com` through a Claude Tag Bundle, that host goes in the credential's `allowed_hosts`, while Google's token host can be left off. Claude Tag obtains the access token from Google and attaches it to Claude's request. In the beta Claude Tag API for Claude Enterprise organizations, this behavior comes from the `gcp_service_account_key` credential type.